`data_analyst_agent.ipynb` is the notebook that must run before the Claude Cookbook's Slack data analyst bot starts. It saves three Claude Managed Agents values to `.env`: `ANALYST_ENV_ID`, `ANALYST_AGENT_ID` and `ANALYST_AGENT_VERSION`. The bot's Python setup code checks each of them and raises a `RuntimeError` when one is not set.

```python
for key in ("ANALYST_ENV_ID", "ANALYST_AGENT_ID", "ANALYST_AGENT_VERSION"):
    if not os.environ.get(key):
        raise RuntimeError(f"{key} not set. Run data_analyst_agent.ipynb first.")
```